Before linking her Claude Team plan, the owner of a catering company asks her developer a budgeting question about their menu-costing tool on the Claude API. Their Claude Console organization tops up its balance automatically when funds get low. Will the plan's monthly API credits hold off those top-ups until everything is used?

They won't. Auto-reload, the Console setting that adds credits at a threshold, is based only on the purchased balance. It ignores the credits included with Claude Max, Ultra, and Team plans. When the purchased balance reaches the threshold, auto-reload fires even if included credits remain.

The developer's answer is to compare the threshold with the purchased balance alone when predicting a reload, leaving the plan's credits out of the sum. The included amount is listed under **Promotional credits** on the Console Billing page at platform.claude.com/spending/billing.